**Q: Since my skills come along when I go self-hosted in Claude Managed Agents, repository skill discovery keeps working as well, correct?**

Those are two separate things, and only the first one holds. Your skills do carry over when you move Claude Managed Agents (beta) from a cloud environment, where Anthropic runs the sandbox, to a self-hosted sandbox that runs on your own infrastructure. Repository skill discovery does not. It is a feature of cloud environments, and you lose it once sessions run in a self-hosted sandbox. An agent that depends on repository skill discovery needs its sessions in a cloud environment, which is also the default choice unless tools must run on infrastructure you control.